**Choosing between server-side and SDK-based compaction**

Developers using Opus 4.6 are pointed to server-side compaction, which manages context automatically without SDK-level configuration. Those on an older model, or those who want a different and cheaper model to write the summaries, can have the Anthropic Python SDK (0.74.1 or later) compress the history instead. This guidance comes from the Claude Cookbook's November 24, 2025 compaction tutorial. Taking the SDK route changes nothing about the tools or prompt. An existing `client.beta.messages.tool_runner` call gains one extra argument, `compaction_control`:

```python
compaction_control={"enabled": True, "context_token_threshold": 5000}
```